An analyst, Farah, notices that the skills in her pre-built Claude plugin only mention "the data warehouse." She ends up saying which system she means whenever she runs a variance report, and a sales colleague does the same for "the CRM."

Pre-built plugin skills reference tools generically. The fix is to name the actual tools in a customize session, opened by selecting the plugin and choosing Edit with Claude from its menu. Naming a tool maps each skill to the right connector, the link between Claude and that system. After Farah names Snowflake, `/variance-analysis` queries Snowflake without asking. After her colleague names Salesforce, `/call-prep` reads from Salesforce without asking.

Farah can name a tool even when its connector isn't turned on. If a named connector isn't enabled yet, Claude lists it for her to connect later.